One implementation can handle both an explicit `computer` tool and Claude's hosted `computer_toolset_20260801` toolset, even though their calls differ in shape. A toolset member arrives as a regular `tool_use` block whose name is the action itself (`left_click`, or `zoom`, which is on by default), marked `toolset_name: "computer"`, and its input lacks `action`. Restoring the name as `action` lets the explicit `ComputerTool` run it. In the computer-use-best-practices demo of anthropics/claude-quickstarts, that step and the routing on `(toolset_name, name)` belong to `ToolCollection.run`.